**Am I in a background or interactive Claude Code session?**

When you can't tell whether the current Claude Code session is one of the background sessions from agent view (research preview) or an ordinary one, there is a direct check. A background session describes itself as `background job · attached` or `background job · unattended`, according to whether a terminal is attached, and every other session describes itself as `interactive`. That text is in the `Session kind` row printed by this command:

```text
/status
```